**Does git still fetch objects on demand when Claude Code creates a worktree? I work in a partial clone.**

That depends on your setup. Claude Code 2.1.309 changed worktree creation and reuse so that git no longer fetches objects on demand in two cases: ordinary clones, and partial clones that have a Bash sandbox configured.

If yours is a partial clone with a Bash sandbox configured, the objects are fetched first rather than on demand. The change applies both when Claude Code creates a new worktree and when it reuses an existing one. For partial clones, the condition to check is whether a Bash sandbox is configured.